**`claude plugin eval init`**

`claude plugin eval init` creates an eval suite for the plugin in the current directory and needs Claude Code v2.1.269 or later. Run it in the plugin's root folder, which holds `.claude-plugin/plugin.json` or the skill's `SKILL.md`. `--eval-dir <dir>` writes the cases into a different directory below the current one; its default is the manifest's `experimental.evals`, else `evals`.

```bash
claude plugin eval init [name] [options]
```